`UnsupportedProtocolVersionError` is one example of a recognized modern JSON-RPC error, and in Model Context Protocol (MCP) revision `2026-07-28` such an error identifies a modern server, one that uses per-request metadata. This holds when a client detects the server's era on stdio and on Streamable HTTP. The client then retries with a supported version and does not fall back. Anything else marks a legacy server, which relies on the `initialize` handshake.